The `conversation` argument that the `tres-request-skill-update` skill (TRES Finance plugin for Claude Code) sends to the TRES MCP tool `save_ai_conversation_feedback` is an excerpt limited to the last 30 exchanges, where an exchange is a user+assistant pair. The entire session history is not included. The format is:

```
USER: <text, redacted>

ASSISTANT: <text, redacted>

TOOL_CALL: <tool_name>(arg1=value1, arg2=value2)
TOOL_RESULT: <one-line summary of the result>
```